Kwame is automating a web map used by a survey office. He has a screenshot of the whole viewport and can see the spot he cares about, 412 pixels in from the left and 96 down from the top. His question is how that position is expressed for a browser action and whether the numbers need converting.

In the Claude platform's beta Messages API, `BetaBrowserCoordinateTarget` describes a point in the browser viewport, measured in viewport pixels. That is the same frame as a full-viewport screenshot, so Kwame's numbers carry over directly:

```json
{"type": "coordinate", "x": 412, "y": 96}
```

Here `type` is `"coordinate"`, `x` counts pixels from the left edge of the viewport, and `y` counts pixels from the top edge. Both are numbers with a minimum of 0, so negative positions are not allowed.